**Smallest working request for project analytics?**

*Just want to test access to Claude's per-project usage data from a terminal. What's the curl, and how does the key go in?*

This is a minimal call to the Claude API's Get Project Usage endpoint, with the API key sent as a Bearer token in the `Authorization` header:

```bash
curl https://api.anthropic.com/v1/organizations/analytics/projects \
    -H 'anthropic-version: 2026-10-21' \
    -H "Authorization: Bearer $ANTHROPIC_API_KEY"
```

Two conditions apply. The key in `ANTHROPIC_API_KEY` must have the `read:analytics` scope, and your organization must be on a Claude Enterprise plan. The results cover projects in the new projects experience, sorted by project ID. Classic projects are reported by `/apps/chat/projects` instead.